A sales engineer for a cloud-misconfiguration scanner is drafting a roadmap slide. A colleague asks how long the model underneath, Claude Mythos 5.2, will stay around, and the engineer has only a guess written in the margin.

Anthropic publishes firmer dates than a guess. Claude Mythos 5.2 was released on November 9, 2026. Its retirement commitment is "not sooner than November 9, 2027", which sets the earliest possible date and does not announce a shutdown on that day. The model's lifecycle status is "Active (verification required)": it is in service, but only organizations verified through one of Anthropic's verification programs can use it. The slide can therefore show November 9, 2027 as the earliest point at which a replacement model might be needed.